**Why Claude Code shows JSON instead of a tool's sentence**

A developer inspecting Claude Code's `stream-json` output may expect an MCP tool's `content` text and find a JSON string in the `tool_result` instead, such as:

```text
{"sides":20,"count":3,"rolls":[7,11,12],"total":30}
```

This happens with the quickstart `roll_dice` tool after it is given an MCP App, an interactive UI that needs data to draw. The tool begins returning an extra object in its result, and Claude Code passes Claude that object, serialized as a string, in place of the text block. The field that causes the switch is `structuredContent`.